A cabinetmaker named Tobias has a client who wants a low bench for an entryway. Tobias can picture it clearly and can put it into words, but he wants a model he can look at, adjust and pass along to the client.

The SketchUp connector for Claude works from exactly that kind of description. The user says what they want to build, and Claude generates models for them to open, refine and share. Trimble's marketplace listing gives three examples of suitable subjects: a room addition, a piece of furniture and a site concept. Tobias's bench falls under the second. He would describe the bench to Claude, open the model it generates, refine it until it matches his intent, and then share it with the client.